**Small frequent clears or occasional big ones? Setting up context editing for an agent that uses prompt caching.**

Choose a few large batches. Context editing on the Claude API removes stale tool results from the conversation, and each clear costs a cache write, so many small clears mean paying that write many times.

Check whether you need it at all, too. Anthropic tested it on an issue-triage agent, using an earlier model without preserved thinking. On the short run of 20 issues, context editing made the run 73% more expensive. On the long run, a variant of the same job with 2.6 times the tokens, it changed nothing. Context levers pay only on sessions long enough to need them, so measure the net cost on your own workload.